Keeping a seller's product description or a customer review from being stored as a fact about the shopper is a matter of input: the component that writes memory sees the user's and assistant's text and never tool results. A precise prompt does the rest, admitting a stated size, a dietary constraint, a fulfillment preference, or a merchant's usual materialized views while excluding listing content and one-off details. This is how the separate memory extractor works in Anthropic's commerce agents guide by Ali Shazal and Matthew Koen, published September 2, 2026.